When an organization switches its Compliance API off, capture of organization activity events stops as well, with one exception: Access Transparency events continue to be captured during the off period. After the Compliance API is turned back on, its activity feed returns those Access Transparency events. The switch that produces this behavior is `state` set to `disabled` in a request to `POST /v1/organizations/compliance_settings`, the Update Compliance Settings endpoint in the beta part of the Claude API reference. A feature that requires the Compliance API can cause that request to be refused.